"Tell me in a few sentences what this thing will do all night," says the co-founder of a running-coach app that uses Claude to write training plans. The developer has an eval and an intention to improve the score, and little else written down.

The plan for an eval hill-climbing loop includes a short approach paragraph that answers this request. A sample version covers four matters. It describes the cycle: a fresh analyzer reads the train traces (transcripts of the cases used for iterating) and proposes one change, which is applied before the full set is rerun and a status table is posted. It limits rounds to changes big enough to show above the eval's noise floor. It names the levers tried early: tool descriptions, the system prompt and `effort`. It caps the run at 8 rounds.